**Q: I've written plenty of prompts already, and I'm trying to decide whether to skim the prompting part of Claude Academy's Vertex AI course. What techniques does it actually go through?**

The module you mean is "Prompt engineering techniques" in the Claude Academy course "Claude with Google Cloud's Vertex AI". It opens with a lesson titled Prompt engineering and then gives one lesson to each of four techniques:

- Being clear and direct
- Being specific
- Structure with XML tags
- Providing examples

Compare those four against what you already practice to decide where to spend time. The module follows "Prompt evaluation" in the course outline and closes with its own quiz.